A Console Admin API key, the admin-created key that manages a whole Claude Console organization, can also be used with the Compliance API to read activity records, known as the Activity Feed. One condition is attached to this ability: the key must have been created after the Compliance API was turned on. The sequence is to enable the Compliance API and then create the key.